"Consent required" is a label on five Vertex keys in Claude Desktop on 3P, among others: `inferenceVertexBaseUrl`, `inferenceVertexOAuthClientId`, `inferenceVertexWorkforceAudience`, `inferenceVertexWorkforceUserProject` and `inferenceVertexWorkforceOidc`. It means that a value delivered by a bootstrap server, which returns configuration to the app, takes effect only after the user approves it. The exception is a bootstrap server whose address was set by machine-scoped device management. The `trustBootstrapDelivery` key overrides this default. Values placed in an MDM profile, the local configuration file or the Enterprise Admin Console apply without approval.